**Q: How can one person try out team workflows in Canopy, like handing work to a colleague?**

Through what the Canopy build plan calls multi-user simulation. The plan, stored as `prompts/canopy/BUILD_PLAN.md` in Anthropic's archived `riv2025-long-horizon-coding-agent-demo` repository, specifies that a person can create multiple users locally and switch between them, which simulates a team in the JIRA-like app. Issues can be assigned to the different users and filtered by assignee.

The plan attaches a caveat to the feature: "All users share same browser storage". Handing work to a colleague therefore means assigning the issue to another locally created user and then switching to that user.